**Q: What exactly does `ProcessEnvironmentWork` allow on Claude Platform on AWS, and should our developer roles get it too, just in case?**

Keep it off developer roles. Grant this IAM action only to principals that run self-hosted environment workers. It authorizes a self-hosted sandbox worker to poll for work items, acknowledge them, send heartbeats, stop them, and post results:

```text
GET  /v1/environments/{id}/work/poll
POST /v1/environments/{id}/work/{work_id}
POST /v1/environments/{id}/work/{work_id}/ack
POST /v1/environments/{id}/work/{work_id}/heartbeat
POST /v1/environments/{id}/work/{work_id}/stop
```

For the worker's own role, you can name `aws-external-anthropic:ProcessEnvironmentWork` in a policy or attach the `AnthropicSelfHostedEnvironmentAccess` managed policy, which includes the action.